Before rotating a GitHub secret used by a Claude Managed Agents session, identify which of two credentials it is. If it serves the GitHub MCP server, it is kept in a vault (a credential store attached by ID), and Go code rotates it with `client.Beta.Vaults.Credentials.Update`. If it was supplied with a mounted repository, the call is `client.Beta.Sessions.Resources.Update`. The beta session params below show where each one enters: `VaultIDs` for the first, `AuthorizationToken` for the second.

```go
params := anthropic.BetaSessionNewParams{
    Agent:         anthropic.BetaSessionNewParamsAgentUnion{OfString: anthropic.String(agent.ID)},
    EnvironmentID: environment.ID,
    VaultIDs:      []string{vault.ID},
    Resources: []anthropic.BetaSessionNewParamsResourceUnion{
        {OfGitHubRepository: &anthropic.BetaManagedAgentsGitHubRepositoryResourceParams{
            URL:                "https://github.com/org/repo",
            MountPath:          anthropic.String("/workspace/repo"),
            AuthorizationToken: "ghp_your_github_token",
        }},
    },
}
```